A language-tutoring app has a settings toggle for a tool option on its agent sessions. When the toggle is off, the app's JSON serializer writes the unset value as `null`, and session creation comes back with status 400.

The Claude Managed Agents API (beta, header `managed-agents-2026-04-01`) doesn't accept this value for the async tools field:

```json
"async_tools": null
```

There are two valid ways to create a session without async tools. One is to leave the field out of the request. The other is to state it explicitly:

```json
"async_tools": {"type": "disabled"}
```

Either way, the response has `{"type": "disabled"}`. The tutoring app can have its serializer skip the unset field, or map the off position of the toggle to the `disabled` object.